GitLab Feature Flags is described in the `migrate-gitlab-flags` skill as "the Unleash-compatible legacy API authenticated with UNLEASH-INSTANCEID". The characterization comes from that skill's description in the Unleash Feature Flags plugin for Claude Code, listed in the Claude marketplace. GitLab Feature Flags is the system that the skill migrates a codebase away from, with a modern Unleash v8 server as the destination.